**Q: I'm on Claude Code 2.1.287. That should be new enough for the mods in claude-code-playground, right?**

Yes, 2.1.287 is the minimum. The mods in the anthropics/claude-code-playground repository, which are `blast-radius`, `replay-theater` and `token-weather`, need Claude Code 2.1.287 or later, and in those versions mods load by default. A mod is a plugin with a hooks module that can change what Claude Code does and draw its own UI. You still bring in each mod that you want, either for a single session with the `--plugin-dir` flag or by installing it after adding the `claude-code/mods` folder as a local marketplace.